When a fresh search finds a vendor or community MCP server for a plant system, that result wins over any tier recorded earlier. This is the precedence rule in the Claude for Manufacturing plugin's `custom-connector` skill: the Tier 1 and 2 search defined in `access-ladder.md` must still be run, whatever the written table says. Candidates already spotted are labeled "Tier 2 seen", which means they still need evaluation before anyone relies on them. The table governed by this rule is the known-systems registry in `known-systems.md`.